**I asked for `billing:attribution` but the token response says `workspace:inference`. Bug?**

*Also, `connection_id` vanished after my first refresh.*

Neither is a bug. For a `billing:attribution` connection in Claude Platform OAuth (beta), the response's `scope` is always `workspace:inference`, whatever you requested.

The `authorization_code` and `refresh_token` grants both return:

- `access_token`, the connection's access token
- `token_type`, set to `Bearer`
- `expires_in`, the seconds until the access token expires, never above `3600`
- `scope`, set to `workspace:inference`

The `connection_id`, such as `ocon_01HV9Z`, comes only from the `authorization_code` grant, so save it when you exchange the code. The field `refresh_token_expires_in` gives the refresh token's remaining seconds and is left out whenever the response has no `refresh_token`.